**One approval after a client meeting**

A single approval from the advisor stands between a finished client meeting and an updated CRM. Ahead of that approval, Claude converts the meeting into a CRM note, lists the follow-ups the advisor promised, and captures the opportunities it heard. The material the advisor approved is what Claude then enters into the CRM. This is the meeting follow-up workflow of Anthropic's Claude for Financial Advisors plugin.